**Q: How can I tell whether a workspace spend limit edit came through the Admin API or the Console?**

Read `request_source` on the `workspace_spend_limit_updated` activity, the Compliance API record of a change to the amount of a workspace-level API spend limit. You get these activities from `GET /v1/compliance/activities`. The field has three possible values:

- `"admin_api"`
- `"console"`
- `"unspecified"`

You will not always get a definite answer from it. Apart from `"unspecified"`, the field is optional and nullable, so it can be missing from the activity or set to null. Code that branches on `request_source` should cover those cases as well as `"admin_api"` and `"console"`.